Nothing has appeared in the approval inbox of a pet insurer's claims team since Tuesday. That day, a developer added Anthropic's "Payments, account numbers, and financial records" block to the system prompt of the Claude claims agent. The agent has a single payment tool, and each call to it pauses until an adjuster approves.

The two pieces work against each other. An adjuster sees a request only when Claude calls the tool, while the block instructs Claude never to initiate a payment, so it is told not to make that call.

There are two fixes. The developer can add a second tool that only requests or queues a payment, giving Claude something the block permits. Alternatively, the agent can be set up as one meant to send payments: remove the sentences starting `Never initiate` and `Prepare the payment request`, and have a person approve every payment call.